About 320px is the narrowest a user can make the area beside a Claude chat where an MCP App stays open, and about half the chat area's width is its default starting size. That area is the side panel, found on web and desktop in the organizations and conversations that have it. To leave it, users click the icon buttons at its top, which either continue to full screen or return to the conversation. MCP Apps are the interactive interfaces that appear in Claude's conversational flow.